Over 6 million educators use the K–12 AI platform MagicSchool, according to its own listing, which also cites curriculum-aligned tools, district-level safety and AI literacy for students. Turning course content into flashcards, quizzes and interactive study materials is the job of StudyFetch, while note-taking with study features is what Notability provides. These three products share the Education tag in "Powered by Claude", the curated list in which Anthropic names businesses that use Claude.